**Q: My sense is that in life sciences we should design regulatory compliance into an AI system at the very start instead of adding it after launch. Am I being overly cautious?**

No, that matches Anthropic's advice. Its Enterprise AI Transformation Guide for Life Sciences says to build compliance into the architecture from day one, and it gives two reasons. Life sciences AI governance has to address frameworks that other industries never encounter. Retrofitting compliance after deployment is also costly, and sometimes it is impossible without rebuilding. Among the frameworks the guide considers most likely to apply to life sciences organizations are Good Practice (GxP) expectations and 21 CFR Part 11, which covers electronic records and signatures.